**We style everything with Tailwind. Is Anthropic's front-end design skill still usable for us, or do people adapt it somehow?**

People adapt it, according to Andrew Qu, Vercel's Chief of Software and the builder of skills.sh, a registry for agent skills. He told Anthropic that users pull the original front-end design skill into their own repo and modify it for the libraries they use. Tailwind was his example. The skill talks about composing CSS classes, so people who prefer Tailwind remove that part and replace it with how they compose classes in Tailwind. Qu described the result as a personalized skill built on the best practices from the original version.